**What mimeType do I put on a directory listed as an MCP resource?**

You can use `inode/directory`. The Model Context Protocol (MCP) specification version 2026-07-28 says servers MAY label `file://` resources with an XDG MIME type, from the freedesktop.org shared MIME info specification, to represent non-regular files that have no standard MIME type of their own. Directories are the typical case. A resource definition for a folder could look like this:

```json
{
  "uri": "file:///project/src",
  "name": "src",
  "mimeType": "inode/directory"
}
```

This is permitted rather than required, and `mimeType` is an optional field on a resource definition in any case.